**Does Claude Opus 4.5 work out on its own how long to think, or is that something I set?**

You set it. Claude Opus 4.5 uses extended thinking, the manual mode found on earlier models, in which you supply a thinking budget through `budget_tokens`. What you're describing, where the model decides how much to think and effort steers that decision, is called adaptive thinking, and it is the mode of the current lineup. On Claude Fable 5.2, Claude Opus 5.6 and Claude Sonnet 5.6, adaptive thinking is always on. Claude Haiku 5.5 also has adaptive thinking, though it is not designated as always on. Migrating from Claude Opus 4.5 to Claude Opus 5.6 means going from extended thinking to always-on adaptive thinking.